Switching accounts or organizations in Claude for iOS erases what you entered in a custom widget if that widget uses a connected app or your location, or gets its content from a scheduled task or a chat. Other custom widgets keep their entries until you switch back. A custom widget is a Home Screen widget that Claude makes in a chat, and the feature is in beta on the Pro, Max, and Ultra plans.